The Claude for Government service changed what it records in release 2026.12.09.1. It began recording the Claude Desktop version, operating system, and installer type that each member runs, and counting them by organization. It also started counting the names of any device settings that the app reports, but not their values.